Cleaning out old work, product analyst Noor tries to remove an artifact in Claude Code. The confirmation appears, she presses `y` out of habit, and nothing happens.

Claude Code 2.1.305 changed the keys for the delete confirmation in `/artifacts`. The letters `y` and `n` no longer answer it. These keys do:

- `1` or Enter keeps the artifact
- `2` deletes it
- Esc cancels

To finish the removal, Noor presses `2`. Enter is worth remembering separately, because it chooses keep: hitting it at this prompt leaves the artifact in place. Anyone who opened the confirmation by mistake can back out with Esc.